**A failed check on the short Operations page**

The short Operations page in the Claude for Manufacturing plugin's morning-plant-pulse skill is subject to a set of checks before anything is written, such as no new numbers and no draft wording. Any failure among them means there is no page. The skill then has Claude's reply say that the short page was not written and give the reason.